**Quick rundown, please: what's inside one item of the `data` array that the Compliance API Activity Feed returns?**

Each item is an Activity object:

- `id`: a unique string.
- `created_at`: an RFC 3339 string for when the activity occurred.
- `type`: a string such as `claude_chat_created`.
- `actor`: a discriminated union whose own `type` determines its other fields.
- `organization_id` and `organization_uuid`: string or null, with the same scope; the second is expressed as a UUID.
- Type-specific fields, such as `claude_chat_id` on chat events or `claude_file_id` on file events.

Both organization fields are `null` for events not tied to an organization, such as activities that belong to an account. On a copy of an activity (the feed copies sign-ins, sign-outs, and some setting changes to linked organizations), they name the organization it was copied to.